**When Claude Code reports "done" too early**

A session may end with Claude announcing completion while part of the job is still unfinished. In Claude Code the usual explanation is that Claude had nothing to test its result against, so it had no way to check its own work. The remedy follows from the cause: give Claude a check to run, such as the one a project requires to pass before anything counts as done.